**Claude Managed Agents: transcript persistence and ZDR**

Claude Managed Agents is a beta feature, used with the header `managed-agents-2026-04-01`. Its sessions are stateful resources, and their transcripts persist until the developer deletes them. The feature is not eligible for zero data retention (ZDR). A single exception exists, namely self-hosted Managed Agents under Legacy ZDR.